Applying the Terraform file for Enterprise Frontier Safeguards (beta) customer-owned storage on Amazon S3 means running the commands from the Claude Console's **Connect storage** dialog, which have your values filled in. Don't edit the file. Review the plan before you type `yes`, on the first apply and on each one after it, and go no further if the first plan would destroy anything. Success looks like `Apply complete!` followed by outputs that include the bucket's name, its region, and the KMS key's ARN.